Marketing, dispatch and customer care at a moving company each use Claude from a separate workspace, while an old prototype still runs in the default one. The controller wants each department billed internally for its share.

Such chargebacks can come from the legacy Usage and Cost API, supported for Claude Console organizations. Group the cost endpoint by `workspace_id`, and add `description` in the same request if line-level detail is wanted:

```bash
curl "https://api.anthropic.com/v1/organizations/cost_report?\
starting_at=2025-01-01T00:00:00Z&\
ending_at=2025-01-31T00:00:00Z&\
group_by[]=workspace_id&\
group_by[]=description" \
  -H "anthropic-version: 2026-10-21" \
  -H "x-api-key: $ANTHROPIC_ADMIN_KEY"
```

The prototype's spending arrives with `workspace_id` equal to `null`, which is how the default workspace is represented for both usage and costs. Amounts are in cents. An Admin API credential is required, since keys scoped to a single workspace don't work. New integrations should prefer the Usage and Cost Analytics API (beta).